**Adding AI analysis to a one-click action**

An action in Anthropic's Email Agent Demo sometimes needs intelligent processing, such as analyzing an email and extracting key information. The handler passes a `prompt` for this. It may also give a `systemPrompt`, a `tools` list such as `["Read", "WebSearch"]`, and a `maxTokens` value, all of which are optional. The shortest form looks like this:

```typescript
const analysis = await context.callAgent<ResultType>({
  prompt: "Analyze this email and extract key info..."
});
```

The method is `callAgent`, available on the demo's `ActionContext` object.